**Why most guidelines shouldn't be hard rules in Claude Code**

A rule written ahead of time can't see the code it will later apply to, and nearly any guideline meets situations where it doesn't fit. Claude, working in Claude Code, has the actual code available and can usually judge the fit better than the rule could. For that reason the usual recommendation is to let Claude decide, keeping deterministic configuration for rules that shouldn't rest on its judgment.